An accounting firm has a bot that looks at an old desktop invoicing program and clicks through its forms, driven by Claude Haiku 4.5. The developer is upgrading it to Claude Haiku 5.5 and runs one copy on the Claude API and another on Amazon Bedrock. She assumes only the model name has to change.

The bot relies on computer use, and the tool version changes with the model. For Claude Haiku 5.5, the `computer_20250124` tool is replaced by the `computer_toolset_20260801` toolset. On Amazon Bedrock, `computer_20251124` also works with Claude Haiku 5.5.

For the Claude API copy, she sets the model to `claude-haiku-5-5` and swaps `computer_20250124` for `computer_toolset_20260801`. For the Amazon Bedrock copy, she can choose either the toolset or `computer_20251124`. Picking the toolset in both places keeps the same identifier across her two deployments.